Importing a design system into Claude Design is what Anthropic calls "the one setup step" for on-brand work. Once a company's design system has been imported, Anthropic says, every output follows that company's brand guidelines. The page for the webinar "Getting Started with Claude Design" describes the result as keeping "every deck, doc, and graphic on brand, with no designer in the loop." How to do the import is one of the webinar's three topics.